`ANTHROPIC_API_KEY`, or the `--api-key-stdin` flag, holds first place in the first-match-wins credential order of the Anthropic CLI (`ant`). Second comes `ANTHROPIC_AUTH_TOKEN` or `--auth-token-stdin`. Third is the profile named by `--profile` or `ANTHROPIC_PROFILE`, and fourth are the Workload Identity Federation environment variables. One exception applies from `ant` 2.17.0: the `--profile` flag takes priority over `ANTHROPIC_API_KEY` and `ANTHROPIC_AUTH_TOKEN`, whereas `ANTHROPIC_PROFILE` does not.